A warehouse robotics company runs its Claude Enterprise MCP tunnel on four Docker Compose machines. To correct the domain, an engineer reran the setup component on the first host, and the log ended with `init completed successfully`. The other three machines still hold the old settings.

With a server certificate that setup issues, three steps remain, in order:

1. Apply the change on the first host.
2. On each host added from it, correct `.env` and, for a new tunnel ID, store a connect token.
3. Copy the new certificate to those added hosts, which applies the change there.

Since her correction involved only the domain, she skips the connect tokens. She finishes by testing the tunnel with a tool call.

For research preview tunnels (**Beta** badge, **Beta token**, or no **Connect tokens** section on the claude.ai page), the sequence applies only on release 3.0.0 or later.